Tomás inherited an order-processing system from a contractor who has since left. It has functions, an HTTP front door, an event bus and some orchestrated workflows on AWS, and he wants an assistant that understands those pieces and can also work with what is actually running in his account.

The AWS Serverless plugin from the Claude plugin marketplace addresses both needs. It equips Claude with knowledge of four AWS services: AWS Lambda, API Gateway, EventBridge and Step Functions. It also ships with an MCP server, the component that enables direct interaction with the user's own AWS serverless resources. The knowledge covers how those four services work, and the MCP server connects Claude to Tomás's real resources. To use AWS Serverless, he needs AWS CLI credentials and an installed SAM CLI.